A karaoke bar's song-recommendation service is being templated for deployment on Azure Kubernetes Service (AKS). The developer wants to know every spot where the GUID of the tenant's Claude API app registration must be filled in, so that one variable can feed them all.

In an Entra Workload Identity setup, that client ID (`<APP_ID>`) has two uses. The pod's token request puts it in the scope `api://<APP_ID>/.default`, which asks Microsoft Entra for a token addressed to that audience. For v2.0 tokens, the Anthropic federation rule, which decides which tokens can be exchanged, holds the GUID in `match.audience`:

```json
"match": {
  "audience": "<APP_ID>",
  "claims": { "oid": "9f8e7d6c-1a2b-3c4d-5e6f-...", "tid": "<TENANT_ID>" }
}
```

Before committing the template, decode an Entra token fetched from the pod and copy its exact `aud` value into `audience`, since the two must be equal. The managed identity's client ID, `AZURE_CLIENT_ID`, fits neither spot.